The `handbook-updates` skill in Anthropic's employment-legal plugin treats a handbook change as a risk when it reduces something the old version promised. The reason the skill gives is that some states treat handbook policies as contractual. According to the skill, reducing a benefit may need more than updating the document, such as advance notice or consideration, and in some cases the reduction can't be done retroactively.